An administrator at an architecture firm was maintaining every company-provided MCP server twice: once where she deployed it and again in the approved list, for fear that Claude Code would block her own servers.

Most of that duplication is unnecessary, because an organization's own servers skip the `allowedMcpServers` check. The exemption covers two groups. The first is every entry in `managedMcpServers`, the managed setting that provides remote servers alongside those users add. The second is any entry in `managed-mcp.json`, the file that deploys a fixed server set, whose values use no `${VAR}` expansion outside `env`.

A `managed-mcp.json` entry that uses a variable in its command or URL, such as `${HOME}/bin/server`, falls outside this exemption, so she keeps an allowlist entry for it. Which `managed-mcp.json` servers get checked has changed between Claude Code versions, so she confirms the behavior for the version her firm runs.